At a busy urban clinic, a study coordinator notices that many patients speak mostly Spanish or Vietnamese. She wonders whether the trial could simply turn away people who aren't comfortable in English, since enrollment would be easier to run. The NIH-FDA Phase 2/3 clinical trial protocol template, found in the clinical-trial-protocol skill in Anthropic's anthropics/healthcare GitHub repository, rules this out. Section 5.2 Exclusion Criteria, which covers the characteristics that make a person ineligible for a study, says: "Limited English proficiency cannot be an exclusion criterion." The template lets some other populations, such as elderly or pediatric participants, be excluded when the protocol gives a clear and compelling rationale, but it states the language rule flatly. A protocol that follows the template leaves English ability off its list of exclusions.